**Our company likes to buy software through AWS. Is Claude Enterprise sold there?**

Yes, the Claude Enterprise plan is available through the AWS Marketplace, at aws.amazon.com/marketplace/pp/prodview-nnvi6wff6ef6m. It's offered in addition to the two direct routes from Anthropic. One is self-serve, where you purchase online at claude.ai/create/enterprise and pay by credit card or ACH bank transfer in USD. The other is sales-assisted, where you contact Anthropic's Sales team at claude.com/contact-sales to discuss what your organization needs. Counting the AWS Marketplace listing, that makes three ways to get Enterprise.